**Making Claude's answers easier to verify**

Comparing Claude's response with outside material goes faster when you already know where to look. Claude can take on part of that effort if you ask it to attach a citation to every claim it makes. You then follow the citations, confirm the statements that are supported, and set aside the ones that need more research on your part. Claude Academy's discernment toolkit, a set of practices for validating Claude's work, names this technique source grounding.